Contracts, decks, financial models, pipeline reviews, regulatory filings and executive reports make up the daily output of many teams whose members never write code. The person who leads such a team is the reader Anthropic addresses in its guide to deploying Claude Cowork, the product that lets people delegate tasks to Claude on their desktop. That guide is called "Deploying Claude across your organization."